**Picking up an organization's settings and provider at login**

To have Claude Code apply an organization's settings and send its work through that organization's cloud provider or gateway, a user runs `claude auth login`. This works for organizations that are managed in Anthropic's Enterprise Admin Console. Support for signing in to such organizations was added in release 2.1.330 of Claude Code, the terminal-based coding tool from Anthropic.